**Where to set up sign-in and start a check on self-hosted Claude Managed Agents**

Suppose a team runs Claude Managed Agents on its own server and wants a review of agent sessions right now, without waiting for the daily one. The **Run check** button does this for risk detection, the feature that has Claude flag risky agent behavior and that some servers can't run. That button is in the console on the team's server. Sign-in for this console is something the team sets up, because a self-hosted Claude Managed Agents server comes with a console of its own.